Raindrop's MCP server on the Claude marketplace includes three tools with "agent" in their names: `ask_agent_question`, `get_agent_conversation`, and `get_agent_progress`. They sit in the same tool list as the server's eval, dataset, signal, dashboard, and memory tools, all of which a user reaches from their coding assistant.